**scArches in the scvi-tools label transfer reference**

scArches is the third workflow option for reference mapping in `label_transfer.md`, a reference file of the scvi-tools skill. That skill belongs to the bio-research plugin in Anthropic's knowledge-work-plugins GitHub repository. Reference mapping, also called label transfer, uses a model trained on annotated reference data to predict cell types in unannotated query data. scArches takes an existing scANVI reference model and extends it with query data, so updates happen incrementally and the model is not retrained from scratch. The other two options are training a new scANVI model on the reference and loading a pre-trained model.